# Migration note: moving a build script from an API key to Google Cloud

A build machine runs `ant`, the Claude Platform CLI, installed with `go install`. The script is moving to Claude Models on Google Cloud (Anthropic managed).

**Before**

```sh
export PATH="$PATH:$(go env GOPATH)/bin"
op read op://vault/anthropic/api-key | ant --api-key-stdin models list
```

The first line exists because Go places the binary in `$HOME/go/bin`, or in `$GOPATH/bin` when GOPATH is set, and the shell must be told to search there. `go env GOPATH` prints the base directory; on a workstation the line belongs in `.zshrc` or `.bashrc`. The second line pipes a key from a secret manager into `--api-key-stdin`, which reads it from standard input and keeps it out of the environment.

**After**

```sh
export PATH="$PATH:$(go env GOPATH)/bin"
export GOOGLE_APPLICATION_CREDENTIALS=/path/to/service-account-key.json
ant --google-cloud-project my-project \
  --google-cloud-workspace-id wrkspc_... \
  models list
```

`ant` accepts any credentials that Google's Application Default Credentials find, and a service account key named by `GOOGLE_APPLICATION_CREDENTIALS` is among them. The project flag may be dropped when the project carried by the credentials is the right one, because that is its default. `--google-cloud-location` is omitted here, which leaves the location at `global`.

**What must be removed.** An API key, an auth token or a profile named with `--profile` takes precedence over Google Cloud settings. The piped key therefore has to go, along with any leftover `ANTHROPIC_API_KEY`. `ant auth status` reports which credentials are in use after the change.